Deshawn, a help desk lead at a logistics company, has been told to "get Claude behind our company login by Friday." Before booking time for the work, he wants to know whether he holds the right permissions or needs to bring in a colleague.

The job is setting up single sign-on (SSO) for Claude with OneLogin as the identity provider, and it has three access prerequisites:

- **A Claude role:** Owner or Primary Owner on Team and Enterprise plans, or Admin in a Console organization. A Console organization also needs a parent organization.
- **A OneLogin role:** Super User access.
- **A verified domain:** the company's domain must already be verified in the Claude organization's settings.

Deshawn is a OneLogin Super User but not an Owner on the company's Enterprise plan, so he schedules the session with the Primary Owner and confirms domain verification first.